**What's the first thing `/research` tells Claude to do in the research-agent demo?**

It tells Claude to divide the topic. The first step of the `/research` command in Anthropic's claude-agent-sdk-demos research agent is called Break Down the Topic, and it gives two instructions: "Identify 2-4 key subtopics or angles to investigate" and "Ensure comprehensive coverage without redundancy".

The aim is a small set of pieces that cover the whole topic while not repeating one another. Those subtopics then feed the second step, Parallel Research, in which Claude is told to spawn researcher subagents for each subtopic. The demo's README gives the same range, describing a Lead Agent that breaks a request into 2-4 subtopics.